`disableSideloadFlags` is a managed setting included in the HIPAA settings example in the anthropics/claude-code repository. With it on a computer, Claude Desktop passes none of the plugins it manages to Code tab sessions or to Cowork (local mode) sessions. Code tab sessions additionally start without the skills enabled for the developer's claude.ai account.